A platform that tags its chat calls with a customer ID but forgets its background summarization calls leaves those background calls attributed to no customer at all. Attribution on the Claude API works one request at a time, so each code path serving an end customer has to pass the `uprof_` user profile ID. SDK and CLI users do that with the `user_profile_id` argument, written in their SDK's casing. Raw HTTP callers, except on Amazon Bedrock, set a header:

```
anthropic-user-profile-id: uprof_...
```